**Why a request that fit on Claude Fable 5.1 now runs out of tokens**

Some Messages API requests stayed inside a tight token cap only because the prompt told the model not to deliberate. That arrangement depends on the model complying, as Claude Fable 5.1 usually does. At `medium` effort or higher, Claude Fable 5.2 goes on thinking, its thinking is counted against the cap, and the cap can be exhausted before any text is written. Look for these requests during migration, then reduce their effort level or enlarge their `max_tokens`.